**Can I delete my handler for direct tool calls now that all my tools are marked as code-execution-only? And does that marking count as access control?**

Keep the handler, and don't treat the marking as access control. In programmatic tool calling on the Claude API, where Claude's code calls your tools from a code execution container, `allowed_callers` does two things: it controls how a tool is presented to Claude, and it is validated against `tool_choice`. It is not a hard API-level block on direct calls.

A supported model such as `claude-opus-5-6` is strongly guided to respect `["code_execution_20260120"]`, but your client should still be prepared for a direct `tool_use` block, marked `"caller": {"type": "direct"}`, for any tool it defines. Because `allowed_callers` must not be relied on as a security boundary, any permission check has to live somewhere other than that field.